"Within" and "outside" are the words allowed for characterizing a household's figures at the top of a client review prep document; "good" and "bad" are not. The comparison is made against whichever reference the document's Data Note names, for example an assigned model, and a figure with nothing to compare against is marked "no stated reference on file". This rule governs the Executive Summary in the template for `/pre-meeting`, a skill in Anthropic's Claude for Financial Advisors plugin.